# Timeline of a Click: Joining a Zoom Session from a GTKmm Window

This sequence follows the Linux GTK example in the partner-built Zoom plugin (`anthropics/knowledge-work-plugins`). The program is a C++ application built on GTKmm, GTK's C++ wrapper. It calls `libvideosdk.so`, the native Zoom SDK, directly from C++. Its interface uses widgets like `Gtk::Window` and `Gtk::Box`, its events travel on Glib signals, and SDL2 draws its video.

**1. The window is constructed.** `MainWindow`, a subclass of `Gtk::Window`, calls `Gtk::make_managed` for each widget. It creates a `Gtk::ComboBoxText` each for camera, microphone and speaker, a Join Session button and a Leave Session button, and one `Gtk::DrawingArea` each for self and remote video, where SDL is embedded.

**2. The button is connected.** Still in the constructor, the join button's clicked signal is bound to a member function through `sigc::mem_fun`.

```cpp
m_joinButton->signal_clicked().connect(
    sigc::mem_fun(*this, &MainWindow::on_join_clicked));
```

**3. The user clicks, and the SDK is initialized.** The handler `on_join_clicked` creates a `ZoomVideoSDKInitParams`, sets its `domain` to `https://zoom.us`, and passes it to `initialize`.

**4. The session is joined.** A `ZoomVideoSDKSessionContext` receives a `sessionName` and a `token`, both read from the window's text entries, and goes to `joinSession`.

```cpp
void on_join_clicked() {
    ZoomVideoSDKInitParams params;
    params.domain = "https://zoom.us";
    m_sdk->initialize(params);
    
    ZoomVideoSDKSessionContext context;
    context.sessionName = m_sessionEntry->get_text().c_str();
    context.token = m_tokenEntry->get_text().c_str();
    m_sdk->joinSession(context);
}
```